Writing up an audit of a coding agent on Claude Fable 5.2, an engineer finds two labels for one break. The local script names one cause, and the Claude API's response header names another. She must choose which goes in the report.

The audit concerns preserved thinking, under which Fable 5.2 thinking blocks become invalid when earlier content is edited. The migration script `prefix_diff.py` compares captured requests and prints verdicts such as:

```text
kind=system_changed; pattern=system_rerendered; sections=system; changed_validated=system.0
```

The `pattern` value is phrased in the API's vocabulary, which makes it look official, but it is the script's guess. Whenever it disagrees with the API's own response header, the header is the authority. She reports the header's value and uses the script's attribution line, which names the site and first changed character, to find the responsible code.